Runway Dev, a Claude marketplace plugin that lets a coding agent manage live-avatar resources in a Runway Dev account, has nine avatar-related tools in two groups. Four concern avatars themselves: `get_avatar`, `list_avatars`, `update_avatar` and `delete_avatar`. Five concern avatar knowledge documents: `create_avatar_knowledge_document`, `get_avatar_knowledge_document`, `list_avatar_knowledge_documents`, `update_avatar_knowledge_document` and `delete_avatar_knowledge_document`.